Operating and securing a server and a database, on top of sandboxes, and installing each new release by your own effort is the workload that comes with self-hosted Claude Managed Agents. A team whose sole need is for the agent's commands and file work to happen on its own machines doesn't have to run the service. It can leave the API, agent loop and storage with Anthropic by choosing self-hosted sandboxes.